**Custom OIDC** is the choice in the Claude Console's Connect workload wizard for any standards-compliant identity provider that has no tile of its own, such as SPIFFE or Okta. The wizard sets up Workload Identity Federation for the Claude API, and it has dedicated tiles for five providers: GitHub Actions, AWS, Google Cloud, Microsoft Entra ID, and Kubernetes. Each of those tiles prefills the issuer URL pattern along with the match fields that the provider's JWTs support.